**The Look into verdict: when to act**

Look into is one of three verdicts in the Compliance API's daily check of stored Security posture attestation activities against current endpoint results. Act on it only when the next run that reads the organization shows it again. A run that did not read the organization neither counts nor restarts the wait. Three decision-table rows differ. Row 6, where a failing check may be shown as Passed, is acted on at once. Rows 10 and 11, where the store lacks an activity, follow the placeholder rules, which govern stand-in records.